Data tables, macros, and VBA operations are outside what Claude can do from its Excel add-in. Someone whose task depends on a macro, on a VBA operation, or on a data table is asking for an unsupported capability of Claude for Excel. Pivot tables are a different case, since the add-in can edit those, along with sorting and filtering.